For Claude Tag tasks that use a member's personal connectors, an organization on the Enterprise plan can have members review every result before Claude posts it ("review"), leave the decision to each member ("choice"), or not offer review of every result ("direct"). On other plans the setting has no effect. A Claude Code agent's creation event, `ccr_agent_created` from the Claude API's GET `/v1/compliance/activities`, reports the value when the agent has one of its own and leaves it out otherwise. The field is named `delegation_result_policy`.